The Common Room plugin for Claude offers two commands for complex workflows that benefit from explicit invocation:

```
/generate-account-plan <company>
/weekly-brief [date range]
```

The first produces a comprehensive strategic account plan with stakeholder mapping, engagement analysis, opportunities, risks and action items. The second generates a full weekly prep briefing, and its date range defaults to the next 7 days.